Devon, a student building a study-group site, pasted Zoom's script tags into his page. He wants the call to appear as a small panel inside his own layout, but the object he needs for that is missing.

The cause is the installation route. In the Zoom Meeting SDK for Web, the CDN provides `ZoomMtg`, which is Client View, the full-page Zoom meeting experience. The object for Component View, the flexible and embeddable UI components, is `ZoomMtgEmbedded`, and it has to come from npm. The Meeting SDK web reference in the Zoom plugin for Claude marks Component View as the recommended option and installs it with one command:

```bash
npm install @zoom/meetingsdk
```

Devon switches from the CDN scripts to the npm package, which gives him `ZoomMtgEmbedded` for his panel.